# How to design an MCP server without roots or sampling

Two Model Context Protocol (MCP) client features, roots and sampling, are deprecated as of protocol version `2026-07-28` and scheduled for removal. A new implementation should be built on the alternatives below.

**Step 1: Pick a route for directories and files.** In place of roots, there are three options: tool parameters, resource URIs and server configuration. As an illustration of the first, a tool of your own design can accept a directory as an argument. These are the `params` of a `tools/call` request, with `_meta` omitted:

```json
{
  "name": "searchFiles",
  "arguments": {
    "directory": "/projects/site"
  }
}
```

**Step 2: Call the LLM provider yourself.** Where a design would have used sampling to request completions through the client, integrate directly with an LLM provider's API. Don't look for a successor method in MCP, because the protocol defines no replacement for requesting completions through the client.

**Step 3: Sort the remaining inputs.** For each value that a tool needs, ask where it comes from. Input that the model can take from the conversation belongs in tool parameters. Input that the user has to decide or provide while the server is working belongs in elicitation, the client feature through which a server requests information from the user. Suppose a lookup finds two matching customers, or a deletion needs confirming: both call for elicitation, since the user has to make that choice during processing.

**Step 4: Check the design for leftovers.** Search for any dependence on roots or sampling and assign each case to step 1 or step 2.